An internal pre-read and an external agenda are the two outputs of a skill meant to help people arrive at meetings prepared. To build them, the skill collects context from Notion, adds Claude research to it, and saves both results back to Notion. The Claude marketplace listing for the Notion Memory plugin gives this description for notion-meeting-intelligence, one of the skills that the plugin includes.